"Sealed Safety Data" is what Enterprise Frontier Safeguards (EFS, in beta) calls prompts, responses, and model reasoning once they are encrypted in Anthropic's format. EFS requires customer-owned storage for this category, so it goes to a bucket in your own cloud account rather than to Anthropic-managed storage. The data is for automated safety monitoring, and your team can't read it, even though you own the storage.